**Q: One of our developers opened an SSH remote session in Claude Desktop and got "Ask your admin to set up Claude on build01". I'm the admin. What does it want from me?**

That card appears on devices that have `sshHostProgramsPreinstalled` on, the setting for hosts where you preinstall Claude's programs. `Ask your admin to set up Claude on <host>` tells you that the host lacks Claude Code, lacks the SSH helper (the remote server), or `doesn’t have the version of Claude this app needs`.

Get the missing versions from the user, who can copy them from the card with **View details** and **Copy details**. Install those versions on the host. Then confirm that the SSH user is able to enter each parent folder of the installed files.